A ski resort runs two automated systems on Claude Platform. Its snow-report writer authenticates with a workspace key, and its lift-schedule agent runs as a service account. When Anthropic flags a message, the developer wants to know which system sent it without reading the prompt first.

The answer is in `actor`, the sender field of a message read from the Safety Cases API. That API is in beta, is part of the Compliance API, and returns the flagged messages listed in a Safety Case.

| Sender | `actor` type | Identifier |
| --- | --- | --- |
| A workspace key | `api_actor` | `api_key_id` |
| A service account | `service_account_actor` | `service_account_id` |

The developer keeps a lookup from those IDs to system names. Her code also handles `actor` being `null`, which means Anthropic recorded no sender, and it accepts types that Anthropic may add.